**I opened our private Slack channel's page in the Claude Tag admin console, and it says there's no subject yet. Did I break something?**

Nothing is broken. The subject is the `sub` claim that names a channel's agent in the identity tokens Claude Tag sends to systems connected through Federated agent access, and some channels don't have one until their first session. A private channel shared across workspaces in a Slack Enterprise Grid is one example.

To get the value, mention `@Claude` in that channel, then reload the channel's page. Look on the **Advanced** tab, under **Identifiers**, for **Subject for federated access**. Copying it requires an organization Owner or an admin with full Claude Tag management permission.